**A student's path through Maieutic, stage by stage**

Maieutic is an IDE (integrated development environment) designed to make students slow down at key moments. Paula Vásquez-Henríquez, a computer science teacher at Universidad del Desarrollo in Concepción, Chile, and a PhD student in Artificial Intelligence researching student–AI interaction patterns, built it for the Built with Opus 4.7 hackathon and placed third. She said she had spent two years watching more students pass tests without understanding their own code, and she argued that autocomplete stops them from completing the metacognitive loop, the thinking about one's own thinking that makes a programmer.

Consider one student working on a Python exercise.

**Specification.** Before any code, the student describes in plain language what the program should do. Claude asks targeted clarifying questions. The editor stays locked until a competent programmer could implement the spec without guessing.

**Coding.** The student writes Python with autocomplete off. A reference question typed into the chat panel gets a direct answer. A reasoning question gets a counter-question rather than a fix.

**Review.** The Intent-Diff Review is the core of the tool. Claude compares the spec with the final code and classifies each divergence as drift, revision or bug. It then raises a neutral, non-accusatory question that prompts the student to explain the issue.

**The instructor's view.** A live dashboard shows the student as one row with a one-sentence cognitive summary, for example "written the spec three times, still hasn't considered empty input". The teacher can click on that student to monitor the student's specific interactions with Claude. Claude also analyzes the full cohort and surfaces misunderstandings shared across the class, so that the instructor can close the gap.